**Q: Where do I set `max_uses` for the advisor in Claude Managed Agents? I'm porting a config from the Messages API.**

There is nowhere to set it. In Managed Agents, the advisor (beta), a higher-intelligence model that the session's primary thread consults mid-turn, is configured through the `advisor` setting in the agent's `multiagent` block. That setting accepts no `max_uses`, `max_tokens` or `caching` options.

Those controls belong to the Messages API version, the tool of type `advisor_20260301`, which supports all three. Leave them out when you port, and write the setting in this shape, with Claude Opus 5.5 as the example advisor:

```json
"advisor": {"type": "enabled", "model": "claude-opus-5-5"}
```